Priya teaches an evening web programming course, and her students' projects mix several kinds of files in one folder. One student asks which of those files will get definition lookups and diagnostics from the PHP plugin that the class added to Claude Code.

The plugin in question is php-lsp, from Anthropic's `claude-plugins-official` repository. It lists one supported extension, `.php`. The plugin supplies Intelephense, a PHP language server, to Claude Code, so its code intelligence applies to PHP files.

Priya tells the student to look at the file name's ending. For files ending in `.php`, Claude Code can use go-to-definition, find references, hover information, and diagnostics, provided that php-lsp is enabled and `intelephense` is on the `PATH`. No other extension appears on the plugin's supported list.